A tax-preparation company is getting ready for its busy season. It runs a help assistant on Claude Sonnet 4.6 under a capacity commitment, and the operations lead assumes that the arrangement will cover the assistant after it upgrades to Claude Sonnet 5.6.

The commitment in question is for Priority Tier, and Claude Sonnet 5.6 doesn't support Priority Tier. This is easy to miss in testing, because it belongs to the migration changes that can affect an application even when every request succeeds.

Anyone with a Priority Tier commitment who moves from Claude Sonnet 4.6, Claude Sonnet 4.5, Claude Sonnet 4 or Claude Haiku 4.5 should plan Claude Sonnet 5.6 capacity without it. For the tax company, that means reworking the peak-season plan before the switch, with Priority Tier left out for traffic on the new model.